**Q: Any examples of IDC Quanta in Claude for a CIO or CFO?**

Anthropic's October 28, 2026 article on IDC gives one illustrative example for each role. IDC Quanta is IDC's technology intelligence platform, which customers can use in Claude.

For vendor shortlists, a CIO evaluating procurement software asks which vendors best fit her existing architecture and business requirements. Claude returns the top three, based on IDC's procurement database and MarketScape research, as an Excel scorecard for the evaluation team.

For analysis of a customer's own numbers, a CFO uploads next year's IT budget and asks how it compares to IDC's forecast. Claude shows where the two differ and by how much, while the data stays private to the customer.